**Decision guide: does the Xweather API & Maps plugin cover your task?**

A developer considering Xweather API & Maps, a plugin in the Claude marketplace, can check a planned task against what its listing says the plugin does.

*Are you building on a MapsGL SDK?* The plugin supports work with the MapsGL software development kits (SDKs) for JavaScript, Apple platforms and Android. A team using any of those three is within the listed scope.

*Do you need weather data from a request?* The plugin builds request URLs for the Xweather Weather API, meaning the addresses that a program calls to get data. According to the listing, it also runs those URLs.

*Is the goal a map picture or map tiles?* Generating static map images, which are fixed pictures of a map, is a listed use. Generating tile URLs, the addresses of the image pieces that make up a larger map, is listed alongside it.

*Should data arrive without being requested each time?* That arrangement is called push data delivery, and setting it up is one of the uses that the Xweather API & Maps listing names.

These four questions follow the four Xweather products that the plugin covers. MapsGL matches the first question, the Xweather Weather API the second, Raster Maps the third and Webhooks the fourth. A project that combines several of them, such as an Android app built on the MapsGL SDK that also needs Weather API request URLs, falls under the same plugin for both parts.